Stored settings on a Slack channel that's already set up survive a refused request in the Claude Tag API, apart from the reply mode exception after a `409`. Error handling for this case should expect an update's errors, because the API treats a repeat setup of such a channel as an update. The API is a beta for Claude Enterprise organizations only, and the request with this behavior is the setup request, Set Up Slack Channel.